**`user.define_outcome`: the launch-your-agent default kickoff**

`user.define_outcome` is the event that Anthropic's launch-your-agent skill uses by default to kick off a Claude Managed Agents session. Sent to `POST /v1/sessions/$SESSION_ID/events`, it combines the task (`description`), a definition of done (`rubric`) and a retry budget (`max_iterations`, default 3, maximum 20), and the agent starts immediately.

```bash
ant beta:sessions:events send --session-id "$SESSION_ID" <<YAML
events:
  - type: user.define_outcome
    description: <task>
    rubric: {type: text, content: "<rubric markdown>"}
    max_iterations: 3
YAML
```

A rubric can instead be `{"type":"file","file_id":"file_..."}`, uploaded first through the Files API (`POST /v1/files`), which is out of beta and needs no extra beta header.